**Design note: modeling settings updates from the Compliance API**

*Context.* An internal tool stores `claude_organization_settings_updated` activities fetched from `GET /v1/compliance/activities`. Each activity has an `updates` array, and each entry's `type` determines the shape of its `current_value` and `previous_value`. This note records how the tool models several of those shapes.

*Switches.* Content redaction (`redact_content`), public projects (`public_projects_enabled`), web search (`web_search_enabled`) and geolocation (`geolocation_enabled`) are on/off settings. Their values are optional booleans or null, so the column needs a third state besides true and false. The type `support_contact_always_include_admins_owners` also has boolean values and uses the same column type.

*Fixed string sets.* The support contact routing mode, `support_contact_mode`, takes `"ai_support_only"`, `"human_support_restricted"` or `"unspecified"`, and it can also be null. The string `"unspecified"` and null are stored as separate values, because the API can return either one.

*String lists.* The type `support_contact_designated_groups` reports arrays of strings, which go into a child table with one row per string.

*Retention rows.* An object in the `current_value` of a `data_retention_periods` update has a `data_type` of `"all"`, `"artifact_private"`, `"artifact_shared"`, `"chat"` or `"project"`, and a `timescale` of `"day"`, `"month"` or `"indefinite"`. Its `duration` is a number with a minimum of -2147483648 and a maximum of 2147483647, so the column has to accept that whole signed range.

*One-sided changes.* The type `members_bulk_seat_tier_assignment` means that every organization member was assigned the seat tier in `current_value`. It adds a `member_count` field for the number of members whose tier changed. No before-and-after comparison is shown for it, since `previous_value` is not populated: members may have been on differing tiers.